**Q: My teammate's Claude Code prompt footer says `← 2 agents`, but mine just says `← for agents`. I'm on a third-party provider. What's the number, and why don't I get it?**

The number counts background agents that are waiting on you. Claude Code v2.1.205 made the `←` hint in the prompt footer of a regular `claude` session show that count, as in `← 2 agents`.

Provider coverage came a little later. Some third-party providers kept showing the plain `← for agents` form until v2.1.210, when the needs-input count appeared on every provider. A version older than v2.1.210 would explain your footer. The waiting sessions themselves are listed in agent view, the research-preview screen opened with `claude agents`, where you can reply to them.